`gke.dns: nodeLocalCache` in the `cma-sandboxes` Helm chart points Claude Managed Agents sandboxes at the cluster's `kube-dns-upstream` Service for name resolution. It is meant for a GKE cluster on kube-dns with NodeLocal DNSCache, where queries from gVisor pods to the kube-dns ClusterIP are dropped because GKE Sandbox does not support the cache's node-level interception. The setting needs `gke.kubeDnsUpstreamIP`, filled with the address this prints:

```sh
kubectl -n kube-system get svc kube-dns-upstream -o jsonpath='{.spec.clusterIP}'
```